**Claude Security plugin: model behavior and scope**

The security policy of the Claude Security plugin for Claude Code separates flaws in the plugin from the behavior of Claude models themselves. Model behavior, with jailbreaks and harmful content given as examples, is out of scope as a plugin vulnerability. The policy adds that such reports still have a destination: Anthropic's responsible disclosure channel, described at https://www.anthropic.com/responsible-disclosure-policy, routes those too.